**Turning off both of Claude Code's Datadog connections at once**

Claude Code's traffic to Datadog is limited to operational telemetry, which is optional, and it goes to `http-intake.logs.us5.datadoghq.com` and `browser-intake-us5-datadoghq.com`. A session running on a third-party provider never contacts these intake hosts, including the case where telemetry metrics default on and the platform has set `CLAUDE_CODE_PROVIDER_MANAGED_BY_HOST`. For sessions that would otherwise send to them, a single environment variable shuts off the pair: `CLAUDE_CODE_DISABLE_NONESSENTIAL_TRAFFIC`.